connect is the component of the Timebase Atlas plugin that links Claude Code to a Timebase Atlas MCP server. It also fixes a connection that is not working. The plugin's listing on the Claude marketplace says connect is for use when the user wants to add Atlas, set it up or sign in to it from Claude Code.